**Connection state and the unlink decision**

A connection is the record that ties a customer's Claude organization to a user profile in your organization, under Linked billing in Claude Platform OAuth (beta). Its state decides whether you unlink before asking for a new approval.

| State of the connection | Unlink first? |
| --- | --- |
| Ended (**Unlinked**) | No, nothing remains to unlink |
| Active, no refresh token | No, unless an access token leaked |
| Active, with a refresh token | Yes, then ask for approval |

The last row applies even when you no longer hold the refresh token.